**Q: Replacing toml's `dump_funcs` lookup table with a `switch` seems like a harmless cleanup to me. Wasn't it?**

The run1-toml difference report, in Anthropic's code-migration-kit-with-claude-code repository, found otherwise and called the table a load-bearing extension point. Translation A, the rulebook-based port of toml 0.10.2's `encoder.py`, kept it as a `Map<string|Function, DumpFunc>` keyed by `_py_type` tags and constructors, which subclasses mutate as in Python. Translation B, the scratch baseline, restructured it into a `switch` in `dumpValue`. That dropped `TomlNumpyEncoder` entirely and made `TomlPreserveCommentEncoder` rely on a duck-typed `isCommentValue`, which misclassifies any leaf object with a `dump` function as a comment.

The verdict was "rulebook right." Because the rulebook had no mapping for type-keyed dicts, A had invented one, and the report said it should be canonized (Amendment 5).